**My plan is simple: let the agent run until the Claude API returns an error that the conversation is too big, catch it, and request a compaction summary then. Any problem with that?**

Yes, by then it is too late. With server-side compaction (a beta feature, header `compact-2026-09-04`), Claude replaces older messages with a summary, but it has to read the whole conversation to write that summary. The request must therefore go out while the conversation still fits in the context window with room to spare.

Pick your own token limit and set it well below the context window. After each response, add `input_tokens` and `output_tokens` from the `usage` field. As soon as that total passes your limit, ask for the summary instead of waiting for the error.